Overnight, the machines behind a property-listing agent went down, and nobody noticed until morning because the backlog happened to be empty. The developer wants to be paged when nothing is asking for work anymore.

Self-hosted Claude Managed Agents (beta) reports this in `workers_polling`, a field of the queue statistics at `GET /v1/environments/{environment_id}/work/stats`. It counts workers, the processes that claim work items and handle sessions, that have polled in the last 30 seconds, and its purpose is liveness alerting. A Python SDK check, run from monitoring tooling outside the worker host with the organization API key:

```python
import os

import anthropic

client = anthropic.Anthropic()

stats = client.beta.environments.work.stats(os.environ["ANTHROPIC_ENVIRONMENT_ID"])
if stats.workers_polling == 0:
    print("no worker polled in the last 30 seconds")
```

Java and PHP call the field `workersPolling`, while C# and Go call it `WorkersPolling`.